**Option+Return (Alt+Enter) on a mention in Claude Docs**

Option+Return on a Mac, or Alt+Enter on Windows, opens a mention of a doc tab (one of a doc's tabs) or of another doc in Claude Docs. The mention must be selected first, which happens when the arrow keys move the cursor onto it. Return on its own doesn't open it. The exception is a doc you can only view, where Tab moves to mentions and Return (Enter on Windows) opens the one in focus.